Code execution and file creation in the Claude apps ships with several technical mitigations from Anthropic. Task duration is limited, as is the time a single sandbox container can be used, to avoid loops of malicious activity. Sandbox environments are isolated and never shared between users. Network, container and storage resources are intentionally limited. A prompt injection classifier detects malicious prompt manipulation and stops execution when it finds any. Anthropic runs ongoing security testing and red-teaming, yet encourages organizations to evaluate these protections against their own security requirements when deciding whether to enable the feature.